A board member listening to a proposal for watching over the company's AI systems asks for a familiar comparison. Uber's Chief Information Security Officer, Philip Martin, supplied one in an interview Anthropic published on October 13, 2026: the insider threat program. He said every company already runs one for its people. Companies accept the sometimes onerous data retention and monitor things they would rather not monitor, because humans occasionally act outside the bounds of their role, for any number of reasons. Martin argued that frontier models introduce the same risk, since they may be directed to act outside the constraints expected of them, so an equivalent capability is needed for AI. In his words, an "insider threat program for models is going to be essential to rolling these systems out safely and securely."